A freelance contractor agrees to deliver a booking tool for a small bicycle repair shop, written with Vaadin. He works alone, so every stage falls to him: starting the project, choosing its look, arranging the fields that customers fill in, and testing the screens without launching a browser.

For this range of work, the Vaadin plugin in the Claude marketplace includes skills that match each stage. One covers project setup, for getting the application started. Two concern appearance: Aura theming and visual design. A skill for form layouts applies to the booking fields. Another handles browserless UI tests, meaning tests of the user interface that run without a browser. These five skills come in the same plugin as its lookups for current Vaadin documentation and the Java API, and its Vaadin Directory add-on search.